**404 on GET /v1/organizations/webhooks/{webhook_endpoint_id}. ID is definitely right. Why?**

With a correct ID, two other causes can produce a `404` from this beta Claude API operation, which retrieves an organization webhook endpoint.

The first is a missing beta header. Every request needs `anthropic-beta: webhooks-2026-10-07`, and without it the response is `404`, exactly as if the API did not exist. Inspect the headers your client really sends.

The second is that Anthropic hasn't turned on organization webhook endpoints for your organization yet. Anthropic enables them per organization, and requests return `404` until that happens.

Both cases give the same status code, so confirm the header first, since that one is in your hands. Organizations with HIPAA readiness enabled don't have access to these endpoints.